**Our stack adds `docker-compose.egress.yml` and has its own project name. Will plain `docker compose up -d` be enough when I replace the server API key on self-hosted Claude Managed Agents?**

Only after you prepare the terminal. List every Compose file in `COMPOSE_FILE`, including `docker-compose.yml` itself and any `docker-compose.override.yml`, and clear three variables:

```bash
unset ANTHROPIC_BASE_URL ANTHROPIC_API_KEY ANTHROPIC_AUTH_TOKEN
export COMPOSE_FILE=docker-compose.yml:docker-compose.egress.yml
```

Export your custom project name as `COMPOSE_PROJECT_NAME` as well. The `unset` line matters even on stacks with no extra files: if those variables stay set, Compose hands their values to your server, and the server uses them for its model calls.